**Q: Writing my own thin HTTP client for Claude, no SDK. To be safe, should I send the key in both auth headers?**

A: Pick one and drop the other, because a direct request to the Claude API should carry the Developer API key in a single header. The standard place is `Authorization`, with the key after the word `Bearer`. The `x-api-key` header is the legacy alternative, and it replaces `Authorization` when you use it. A Messages request authenticated with `Authorization` has these headers:

```http
POST /v1/messages
Authorization: Bearer YOUR_API_KEY
anthropic-version: 2026-10-21
content-type: application/json
```

Substitute the key that you created in the Claude Console for `YOUR_API_KEY`.